A campus radio station's script tool has a dropdown where producers pick either `claude-opus-4-5-20251101` or `claude-sonnet-4-6`. The studio Wi-Fi sometimes drops a script halfway, and the developer wants the retry to finish it rather than start over.

Recovery on the Claude Messages API means saving the text that arrived and sending a continuation request, whose shape depends on the model generation. In Python:

```python
# Claude 4.5 and earlier: partial text begins a new assistant message
{"role": "assistant", "content": partial}

# Claude 4.6 and later: partial text goes in a user message
{"role": "user", "content": f"Your previous response was interrupted and ended with {partial}. Continue from where you left off."}
```

The Opus 4.5 choice therefore gets the assistant message, and Sonnet 4.6 gets the user message. Tool use and thinking blocks can't be partially recovered on either. Streams with structured outputs or strict tools are discarded and re-sent instead.